To look up the details of one specific role in an organization through the Claude API, send a GET request to `/v1/compliance/organizations/{org_uuid}/roles/{role_id}` on `https://api.anthropic.com`. The caller needs to know the organization's UUID and the role's ID in advance, because both go into the path. The response covers only the requested role. This operation is named Get Compliance Role.